**Worked example: searching for a faster support summarizer on the Claude API**

Suppose a team summarizes support tickets with the Claude API, has an eval for that workload, and wants many latency changes (levers) compared in a measured search.

The engineer begins with the plan. It lists every lever suited to this workload's shape, one that the product owner requested, and a newer one found while preparing. Each excluded lever gets a reason. The plan also gives the running order, the duration, a price range and the expected deliverable. Once the levers, the measuring budget and the cost limit per task are agreed, she runs the baseline, which is the current setup. She records five decision rules and prices the plan while holding back the final re-run.

During the sweep over model, effort and thinking, the owner asks whether a larger model or a higher effort level should be excluded as too expensive. Both count as paid levers, but their cost per task stays unknown until they run. The engineer puts them in the quick first pass and assesses them on the cost it records.

With the sweep finished, she measures each remaining change once. She then switches groups of changes on together, which the method calls combinations, using the best configurations of model, effort and thinking as the base.

After she selects the two results, the best at no more than today's cost and the best within the limit, she re-runs both in a fresh pass. The owner receives those numbers and chooses.